Some plugins reach Claude Code by being synced from claude.ai. To turn one of those on or off from a shell or script, run `claude plugin enable` or `claude plugin disable` and append the `@synced` suffix to the plugin's name, which gives the argument `<name>@synced`. Switching off a synced plugin called `formatter`, for instance, is done with `claude plugin disable formatter@synced`, and the same argument works with `enable` to bring it back.